Quantities matter in a bakery's wholesale ordering assistant: the `place_order` function needs a product code and a whole number of trays. The developer has been adding capital-letter reminders to the prompt and a pile of cleanup code, hoping the arguments will match the declared shape.

The Claude API feature for this need is strict tool use. Each tool has an `input_schema` that describes the input it accepts, and strict tool use is the way to have Claude's tool inputs follow that schema. It is switched on in the tool definitions by setting `strict: true`, here on the definition of `place_order`.

Strict tool use concerns the inputs. The function itself can still fail while running, for example if the order system is unreachable. In that case the app replies with a `tool_result` block that carries the error message and `"is_error": true`.